**The laptop worker runs fine. Can the whole team share it?**

*My local `ant beta:worker poll` experiment against our self-hosted Claude Managed Agents server went well, and I'd love to leave it running for everyone's sessions, including some that use repositories. Any reason not to?*

There are three. The local worker holds the environment key. It runs every session's tools in one process. And it doesn't clone a session's repositories: the session runs without them, and your client gets no error, so the gap is easy to miss. Use that worker for local experiments and nothing else.

For anything beyond an experiment, start one container for each session and run `ant beta:worker run` in it. Don't pass `ANTHROPIC_ENVIRONMENT_KEY` into that container. Pass the work item's secret, which the server accepts for that one session only.